**Q: If I'm directing a Cowork session from my phone and Claude visits a website, whose traffic does the site see? My phone's? Anthropic's?**

Neither. Browser traffic in Claude Cowork on Team and Enterprise plans comes from the user's machine, the one where the Claude Desktop app runs. To the people operating the site, the visit looks like traffic from that device. Steering the session from the web or from Claude Mobile doesn't change this. If the desktop app is running on your office computer and you send instructions from your phone, site operators see traffic from the office computer.